The security-guidance plugin for Claude Code, which has Claude review its own changes for vulnerabilities, is installed differently depending on where you run Claude Code. The terminal uses the `/plugin install` command at the prompt. In a local session of the Claude desktop app, follow the plugin install steps for the Desktop app instead. In the VS Code extension, install the plugin from the **Manage plugins** dialog.